An organization may want Claude to ask before fetching most websites while still fetching its allowed sites with no prompt. Since Claude Code 2.1.345, the managed setting for this is `permissions.webFetchAllowRulesSkipAsk`. An organization may also want the power to exclude commands from the sandbox reserved for admins alone. The same release supplies a second managed setting for that purpose, named `sandbox.allowManagedExcludedCommandsOnly`.